Lucía runs engineering for a small publisher. Her team has one packaged procedure for house style and another for fact-check notes, and she has been making two Claude API calls per manuscript on the assumption that a request takes only one.

A single call can carry both. Each procedure is a Skill, an uploaded folder with a `SKILL.md` instruction file, and the `container.skills` field of `messages.create` is a list, so several Skills can be layered together. In the Anthropic Python SDK, with `style_skill` and `check_skill` returned by `client.skills.create`:

```python
container={
    "skills": [
        {"type": "custom", "skill_id": style_skill.id, "version": "latest"},
        {"type": "custom", "skill_id": check_skill.id, "version": "latest"},
    ]
}
```

Lucía passes that argument to `client.messages.create` and also enables the code execution tool, which the Claude API requires for Skills.